**Q: Where do I start debugging `` `tool_result` blocks must come before other content ``? Messages API, async tools.**

Locate the content that precedes the late result, meaning the `tool_result` you sent for an async call after its first, running result. The right fix depends on which of two places holds that text, image, or other block.

* **The same `user` message as the late result:** Reorder the message so that its `tool_result` blocks are ahead of the other content.
* **Its own `user` message right before the late result:** Move the content after the results, or drop it.

The second case is easy to overlook, because the message with the late result looks correct when you read it alone. The API merges consecutive `user` messages, so the earlier message's content still lands ahead of the result.